Launching Claude for iOS with the Action button requires a one-time assignment on iOS 18 or above. Inside the Settings app, the "Action Button" settings are the starting point. Swiping there eventually brings up "Controls," where the option "Choose a Control..." appears. After clicking it, the user scrolls to the control for the Claude app, which is labeled "Open Claude," and then clicks back into Settings to finish.